**Is the Insights page on claude.com just a product changelog, or is there something more to read there?**

It isn't a changelog. Insights, found at claude.com/resources/insights, is a resource section of claude.com that gathers research, trends, and analysis. Its subject, in the page's own words, is "how AI is reshaping the way organizations work, plan, and build." The articles listed there show the range: "The political economy of multi-agent governance" (Dec 9, 2026), "Migrating our Messages API to Rust" (Nov 25, 2026), "Building commerce agents with Claude" (Sep 2, 2026), and "How people are using Claude Cowork" (Jul 7, 2026). Many entries carry a product label such as Claude Platform, Claude Enterprise, Claude Code, or Claude Cowork.